**A `left_click` on the desktop errored, yet the `navigate` that followed it in the same turn still ran. Is that a bug in the tool runner?**

That's the intended behavior. In the beta browser and computer toolsets of Anthropic's Python and TypeScript SDKs, the tool runner treats a failure as local to the toolset it happened in. Once a call fails, the runner skips the remaining calls of that turn that target the same toolset, and nothing more. Your `left_click` belonged to the `computer` toolset, so any later `computer` calls in that turn were skipped. The `navigate` carried the `toolset_name` value `browser`, so it went ahead. The rule is symmetric: a failed browser call skips the turn's later browser calls only.